Giving a Zoom Contact Center role to a user, taking it away, and seeing who holds it are three API operations with scopes of their own, distinct from those for creating or editing roles. The Zoom plugin's granular OAuth scopes reference, part of Anthropic's knowledge-work-plugins GitHub repository, pairs them as follows:

```
Assign a role          contact_center:write:role_user:admin
Unassign a role        contact_center:delete:role_user:admin
List users of a role   contact_center:read:list_role_users:admin
```